**Halfway through a Claude API conversation I changed `output_config.effort` from `high` to `low`, and the cost numbers came out odd. Did I break something?**

You invalidated the prompt cache. Changing the top-level effort value in the middle of a session discards the cached prefix, so the turns after the switch aren't priced on the same footing as the ones before, and the comparison between levels is distorted. For measurement, give every effort level a separate session. If what you want in production is different effort on different user turns, there is a per-message form of effort that keeps the cached prefix. Check where that form is accepted, when a change takes effect and how long it holds before relying on it.